**Reconnecting connectors and append-only conversations**

Keeping thinking blocks valid on Claude models with preserved thinking, for instance Claude Haiku 5.5, means leaving everything already sent unchanged. A connector that drops, reconnects and returns a different tool list does not fit that pattern naturally. Neither does an existing tool that needs a new description. The obvious candidate falls short: in the beta `mid-conversation-tool-changes-2026-07-01`, `tool_addition` announces a tool by reference, so it cannot carry updated text for a name that is already in use.